Learning about one's own codebase is a suggested use of the `/feature-dev` workflow, alongside building features. The tip reads "The exploration phase teaches you about your own codebase," referring to the phase in which agents analyze existing code and patterns. It appears under the label "Use for learning" in the README of the Feature Development Plugin (feature-dev), an Anthropic plugin for Claude Code.